**Q: How do I find out which plugins are in a Claude Tag bundle through the API?**

Use the Get Bundle Plugins endpoint, which belongs to Anthropic's beta organization API for Claude Tag. Send a GET request with the Bundle's ID in place of `{bundle_id}`:

```
GET /v1/organizations/claude_tag/bundles/{bundle_id}/plugins
```

The response gives the identifiers of the Plugins that the Bundle holds. The same path also accepts POST, but that method is a separate endpoint, Update Bundle Plugins, which replaces the Bundle's Plugins. For reading the current list, GET is the method to use.